The renewal CronJob shipped with the MCP tunnel Helm chart (Claude Platform, research preview) runs daily and renews the server certificate locally. It never calls the Tunnels API. Its ServiceAccount is separate from the setup component's, although the name is likewise derived from the Helm `fullname`. Kubernetes RBAC is the only permission the job needs, and the chart grants it. Your Workload Identity Federation rule therefore does not have to cover this ServiceAccount.